**I retried a Claude OAuth revocation after a 503 and the response listed fewer connections than the customer had. Were some missed?**

A shorter list is expected if the first attempt ended some of them. In Claude Platform OAuth (beta), a `503` from the revocation endpoint means the request didn't finish, and anything it ended stays ended. The retry finishes the rest, and its `revoked_connection_ids` list leaves out connections the earlier request already ended:

```json
{
  "revoked_connection_ids": ["ocon_01HV9Z"]
}
```

Retry with backoff, using the same parameters and a new client assertion, the JWT that authenticates your app. If you revoked by `user_profile_id`, retry within a day; a `connection_id` request can be retried at any time.